A data analyst at a bakery chain built a tool that draws weekly sales as a chart in the chat. He added a "Done" button that has to be clicked before the conversation can move on, and colleagues complain that everything stalls until they press it.

The design note he needs is in the build-mcp-app skill from Anthropic's mcp-server-dev plugin: "Don't block on widget results for read-only tools." A widget is an interactive component that an MCP app renders inline in chat. When it only displays data, as a chart or a preview does, the skill says it shouldn't require a user action to complete.

The tool should return the display widget and a text summary in the same result. That lets Claude continue reasoning from the summary without waiting, so the analyst can drop the required click.